**Progress updates by model family**

Progress updates (Claude API beta) are notes between tool calls delivered as `thinking` blocks. Nine models write them:

- Fable: `claude-fable-5-2`, `claude-fable-5-1`, `claude-fable-5`
- Mythos: `claude-mythos-5-2`, `claude-mythos-5-1`
- Opus: `claude-opus-5-6`, `claude-opus-5-5`
- Sonnet: `claude-sonnet-5-6`, `claude-sonnet-5-5`

Any other model puts such notes in `text` blocks. Claude Opus 5.6, Claude Sonnet 5.6 and Claude Sonnet 5.5 add a length condition: a note becomes an update only when it runs longer than a sentence or two, and shorter remarks remain `text`.